A travel-deals newsletter uses an agent to check ferry timetables on operators' websites. The developer switched on the tools for searching the web and reading pages, and the run starts without trouble, yet every lookup comes back with nothing.

Enabling the tools is only half of the setup in Claude Managed Agents. `web_search` (finding pages) and `web_fetch` (reading a URL) are turned on in the agent's config, but the environment, which describes the sandbox, also has a say. Under `limited` networking, the web tools are restricted to the hosts in the environment's `allowed_hosts`. When `allowed_hosts` lists no hosts, those tools return no page or search result.

To fix the newsletter agent, the developer adds each ferry operator's site to `allowed_hosts` in the environment. Listing a host there also opens it to the sandbox.